Corporate development staff at a regional grocery chain test a deal-review tool built on the Claude API. Given a thin report on a possible acquisition, the tool writes confidently about integration risks that the report never covers.

Explicitly giving Claude permission to admit uncertainty can drastically reduce false information like this. The prompt names the topics and supplies a sentence for Claude to use when it can't support an assessment:

```text
As our M&A advisor, analyze this report on the potential acquisition.

<report>
{{REPORT}}
</report>

Focus on financial projections, integration risks, and regulatory hurdles. If you're unsure about any aspect or if the report lacks necessary information, say "I don't have enough information to confidently assess this."
```

The instruction covers two cases: Claude being unsure, and the report missing needed information. Hallucinations remain possible, and an acquisition is high-stakes, so critical points still need validation.